**How much would narrower searching save?**

A finance manager at a travel-guide publisher asks what the company gains by making its Claude Opus 5.6 fact-checking agent read less. The developer is considering this text at the start of the system prompt:

```text
Keep each tool output small. Use narrow search terms and print only the few lines or the one section you need. Widen only if the first look misses. The reader sees only your final answer, not your research, so anything you found and left out is lost to them.
```

In Anthropic's testing, it reduced needless research and cut cost by 10–33 percent on document and research tasks. The same testing showed slightly lower scores on web research and workflow evaluations. Since the fact-checker searches the web, the developer should compare quality on real destination checks, with and without the text, before promising savings. It isn't recommended for coding.